The plugin-structure skill, one of seven in Anthropic's plugin-dev toolkit for Claude Code plugins, includes three example structures: minimal, standard and advanced. Its two reference docs are component-patterns and manifest-reference, and its core SKILL.md runs to 1,619 words. Among the phrases that trigger it are "plugin structure", "plugin.json manifest", "auto-discovery" and "plugin directory layout".